**`metadata` in Create Session (Claude Managed Agents on Amazon Bedrock, beta)**

`metadata` is an optional body parameter of `POST /anthropic/v1/sessions` that attaches arbitrary key-value pairs to the new session. It is a map whose values are strings. Three limits apply: a session holds at most 16 pairs, a key can be up to 64 characters long, and a value can be up to 512 characters long.

```json
{
  "metadata": {
    "project": "inventory-sync",
    "ticket": "4821"
  }
}
```